With one saved login per workspace, a user of the Anthropic CLI (`ant`) needs a way to see which named profiles exist and a way to change the one that Claude API commands use by default. Inspection is the job of `ant profile list`. Changing the default belongs to `ant profile activate`, which takes the profile's name:

```sh
ant profile activate <name>
```